**Detecting a truncated file read (Python Agent SDK)**

Reading a whole file can exceed the token cap, and Claude then gets only the first page in `content`. The Python Agent SDK signals this case by including `truncatedByTokenCap` set to True in the `file` object of a `"text"` result from the `Read` tool. That object also reports the full file length as `totalLines`, the returned amount as `numLines`, the first returned line number as `startLine`, and the path as `filePath`.

```python
# output is a Read output dict with type "text"
f = output["file"]
if f.get("truncatedByTokenCap"):
    print(f["numLines"], "of", f["totalLines"])
```